**Q: What does the 0.20.0 Helm chart do with IPv6 ranges in the egress gateway's internal network list? We're upgrading self-hosted Claude Managed Agents on Kubernetes from 0.15.0.**

It refuses them. Any Kubernetes deployment that's upgrading from 0.17.0 or earlier and sets `egress.gateway.internalCIDRs` has to delete the IPv6 entries from that list, and 0.15.0 falls in that range.

Deleting the entries is only half of the task. You also need to check that the egress gateway reaches three destinations without that list:

* the Kubernetes API
* DNS
* your server